**`scroll_to` versus `scroll`**

`scroll_to` takes a referenced element as its `target` and scrolls it into view. `scroll` works from a position instead: its `target` is a viewport coordinate, and `scroll_direction` is one of `"up"`, `"down"`, `"left"` or `"right"`. An optional `scroll_amount` sets the distance in scroll-wheel notches, from 1 to 10, with 3 as the default. These are the two scrolling members of the Claude API's browser use tool (`browser_toolset_20260801`). Since the API leaves input bounds unenforced, the application running the browser should validate the notch count.